# Comparing 'disabled' and 'between_tools' in `anthropic_models`

The `anthropic_models` data source of the Anthropic Terraform provider (public beta) lists models and their capabilities. Under `items.capabilities.thinking.types` it gives four nested attributes, `adaptive`, `between_tools`, `disabled` and `enabled`, each named for a thinking type and each holding a read-only Boolean called `supported`. Two of these types, 'disabled' and 'between_tools', turn thinking off.

## What each type means

- **'disabled'** means that thinking is turned off.
- **'between_tools'** also means that thinking is turned off, with one addition: any short progress updates that the model writes between tool calls come back as thinking blocks.

## What a false value means

The two attributes follow the same rule. `items.capabilities.thinking.types.disabled` is false exactly when a request that sends 'disabled' gets a 400 from that model. `items.capabilities.thinking.types.between_tools` is false exactly when a request that sends 'between_tools' gets a 400 from that model.

## What a true value leaves open

Neither flag guarantees that a whole request will succeed. A request that sends 'disabled' or 'between_tools' can still be rejected for a different reason. One such reason is an effort level that the model does not allow while thinking is off.

## Models without thinking

The `disabled` attribute has one further documented property: it is true on a model that does not support thinking. A true value there shows that the model accepts type 'disabled', and it does not show that the model is able to think.